**Q: Claude Code keeps giving me 401s and complaints about an OAuth token. Is this a server problem on Anthropic's side, or something else?**

Claude Code classes these as authentication errors, not server errors. The group includes:

- `OAuth token revoked`
- `API Error: 401 OAuth` followed by `token has expired`
- `Failed to authenticate: OAuth token revoked`
- `API Error: 401 Invalid authentication credentials`
- `Failed to authenticate: OAuth session expired and could not be refreshed`

A server error reads differently, for example `API Error: 500 Internal server error`. When you see one of the five messages above, troubleshoot it as an authentication problem.